**If my Claude Managed Agents sessions run in a self-hosted sandbox, do the memory files on my disk become the authoritative copy? Do I lose version history and Console editing?**

Your disk holds only a working copy, which the SDK worker (`EnvironmentWorker`) downloads and syncs. The memory store kept on Anthropic's side is still the source of truth. Memory versions, redaction, and viewing or editing memories in the Console all behave as they do for cloud sessions, where Anthropic runs the container. You can also watch memory activity in the session's event stream: the agent's reads and writes of memory files show up there as ordinary tool events.